**Opting out of Gmail, Calendar, and Drive access in Claude**

Opting out of Claude's Google integrations can happen at two levels. A single user turns off specific tools directly from the chat interface. For an entire organization on a Team or Enterprise plan, the decision belongs to an Owner or Primary Owner, who switches off the Google Workspace connectors in Organization settings > Connectors.